**Q: To hide a few tools from Claude, do I have to ask the MCP server's owner to remove them?**

No, you can filter on your side of the request. The MCP connector, a beta feature of the Claude Messages API for remote Model Context Protocol servers, offers three ways to decide which tools Claude gets from a server:

- Enable all of the tools.
- Allowlist specific tools, so only the ones you choose are enabled.
- Denylist unwanted tools and keep the rest.

Hiding a few tools is the denylist case. Beyond that, individual tools can receive their own custom settings. All of this is configured in the server's `mcp_toolset` entry in the `tools` array.